**Worked Example: One Product Launch with the Claude Marketing Plugin**

Suppose a small team is launching a product and uses the Marketing plugin for Claude at four points in the project. Each stage below uses one of the plugin's slash commands.

*Planning.* The team starts with `/campaign-plan`. A product launch is one of the uses the command is meant for, alongside lead-gen (lead generation) pushes and awareness campaigns. It returns a full campaign brief with six parts: objectives, audience, messaging, channel strategy, content calendar and success metrics.

*Writing.* Say the calendar calls for a landing page, a press release and a blog post. All three are formats that `/draft-content` covers, as are social media, email newsletters and case studies. The drafts come with formatting specific to each channel and with SEO recommendations.

*Checking.* Before the press release ships, the team runs `/brand-review` on it, since checking a draft at that moment is one of the command's intended uses. The review measures the text against the team's brand voice, style guide and messaging pillars. Deviations are flagged by severity, and they come with specific before/after fixes, so the writer sees both the original wording and a suggested replacement.

*Reporting.* When the campaign ends, the team turns to `/performance-report`, which is meant for wrapping up a campaign as well as for weekly or monthly reporting. The resulting report sets out key metrics, analyzes trends, records wins and misses, and offers prioritized recommendations for optimization.